**Q: Once the agent goes quiet in an async tools session, is it stuck until its scripts finish? My users will want to interject.**

They can. In a Claude Managed Agents session with async tools (beta, select models), the agent calls tools through short scripts, and a script ending is only one of three things that end its wait. The other two are a script giving output and a message arriving, so a user's message is enough.

What follows is up to the agent. It can respond, start more scripts, or wait again. That means output from a script does not guarantee an immediate reply, since waiting again is one of its options.